**Using your skills and connectors while browsing**

Someone who wants their Claude skills and connectors available in a browser conversation can open the side panel of Claude in Chrome. Anthropic announced that this panel is now a Claude Cowork session, and that skills and connectors carry over into it. Browser conversations that take place there make use of both.